The safe harbor check is the sixth and last step of the estimated liability calculation in the tax-season-organizer skill, part of Anthropic's Small Business plugin. In this step Claude notes whether the user should verify their estimated payments against prior-year tax. The benchmark the skill gives is 100% of the prior year's tax, rising to 110% if adjusted gross income (AGI) is over USD 150k.